A developer building a code migration agent raised her worker's parallel limit to 8, but the tool calls in her test session still run in sequence. She suspects that the setting was ignored.

The setting is `max_concurrent_calls` (TypeScript: `maxConcurrentCalls`; Go: `MaxConcurrentCalls`) on `EnvironmentWorker`, the SDK helper for self-hosted sandboxes in Claude Managed Agents (beta). A value above 1 lets calls from different session threads overlap. Calls within one thread continue to run one at a time, and her test session has only one thread.

Sessions with async tools are the exception. In those, the one-at-a-time rule applies only to calls to the same built-in tool. The `write` and `edit` tools count as a single tool for this purpose, so a `write` call and an `edit` call there still take turns.